`ai_powered_artifacts_enabled` reports whether artifacts can use Claude, and `artifact_connectors_enabled` reports whether artifacts can use connectors. `artifact_motion_record_enabled`, whose admin setting is "Record in Motion", reports whether members can record their screen, camera and microphone and add the recording to a Motion artifact. These three are Boolean entries in the effective organization settings that Anthropic's Compliance API returns from `GET /v1/compliance/organizations/{organization_id}/settings`.